A developer writing a validator compares a machine-generated part description with one an estimator typed. Several fields are empty on the typed one, and she needs to know which gaps are legitimate.

In the model section of the claude-for-manufacturing plugin's geometry estimate, three fields are required: `origin`, `cad_backend` and `document_integrity`. The `cad_backend` value is `fusion` or `none`. It is `none` on `hand_entered` estimates, and on `customer_step` estimates when the STEP file was read as text without CAD.

Other fields may be empty. `document_ref`, the new Fusion document the model lives in, is null on `hand_entered`, and so is `generated_at`, a timestamp with zone. `model_checks` is an object or null. It holds the bounding box and volume read back from the model, plus the hand calculation they were checked against, each with its unit.